**Create a Credential: the 200 response (Claude API, Managed Agents beta)**

Create a Credential, `POST /v1/vaults/{vault_id}/credentials`, adds a credential to a vault in the Managed Agents beta. On success it answers with HTTP 200 and a JSON credential object. For a static bearer credential, which holds a token for an MCP server, the object has nine top-level fields: `id`, `archived_at`, `auth`, `created_at`, `metadata`, `type`, `updated_at`, `vault_id` and `display_name`.

```json
{
  "id": "vcrd_011CZkZEMt8gZan2iYPQfSkw",
  "archived_at": null,
  "auth": {
    "mcp_server_url": "https://example-server.modelcontextprotocol.io/sse",
    "type": "static_bearer"
  },
  "created_at": "2026-03-15T10:00:00Z",
  "metadata": {
    "environment": "production"
  },
  "type": "vault_credential",
  "updated_at": "2026-03-15T10:00:00Z",
  "vault_id": "vlt_011CZkZDLs7fYzm1hXNPeRjv",
  "display_name": "Example credential"
}
```